**Elicitation cards in a Claude Code cloud session**

An elicitation card is how an MCP server's request for input, such as a value or a sign-in, can appear in a Claude Code cloud session, at claude.ai/code or in the Desktop app's **Code** tab. If the card appears, the request is answered on it:

* **Form mode**: fill in the fields, then click **Submit**.
* **URL mode**: click **Open link**, finish the flow it opens, then click **I'm done, continue** on the card.

**Decline** refuses the request. Claude continues once the server responds.